**Long GitHub Actions job: does auto-refresh mean I write the JWT once?**

*My workflow runs one lengthy script against Anthropic's Admin API, followed by a handful of `ant` commands. The SDK refreshes tokens itself, so I planned to write the identity token file at the start and forget it.*

One write isn't enough. GitHub Actions tokens include a `jti` claim, and workload identity federation accepts such a JWT only once by default. The file named in `ANTHROPIC_IDENTITY_TOKEN_FILE` needs a fresh JWT before each new process and before each refresh, including refreshes inside your long script.

For the `ant` commands, switch from the federation environment variables to a federation profile. The profile saves the access token between commands, which makes it the better fit for running several in a row.